AppLocker rules for Claude Desktop on third-party (3P) on Windows should allowlist the agent helper by publisher rather than by path. The agent helper is the signed binary that runs chats, tasks, and Code sessions. An AppLocker publisher rule matches the publisher name, and Anthropic's two listed signing certificates, one issued October 2025 and one issued October 2026, share the name `Anthropic, PBC`.